Audit trails, review evidence and change documentation make up an AI pilot's validation record, and Anthropic's advice is to gather them while the pilot is under way so that nothing has to be reconstructed afterward. User input should be gathered in a structured way too, covering what people route around, what surprises them and what they would protect if the tool vanished. Both practices appear under Days 31–60 of the 90-day roadmap in the Enterprise AI Transformation Guide for Life Sciences.